**`validateArchive` and `validateRepository` in the Anthropic TypeScript SDK**

`validateArchive` and `validateRepository` are the two validation methods on the beta resource `client.beta.organization.pluginMarketplaces`. The first sends POST /v1/organizations/plugin_marketplaces/validate_archive, and the second sends POST /v1/organizations/plugin_marketplaces/validate_repository. Each validates a plugin marketplace, takes a params object with no positional marketplace ID, and returns a `BetaPluginMarketplaceValidationReport`.

```ts
// Both -> BetaPluginMarketplaceValidationReport
await client.beta.organization.pluginMarketplaces.validateArchive({ ...params });
await client.beta.organization.pluginMarketplaces.validateRepository({ ...params });
```